A team that calls the Usage and Cost API or submits work through the Message Batches API cannot do so on the Google-operated Claude service in Agent Platform. Three further endpoints are missing alongside those two, namely the Compliance, Admin, and Models APIs. That brings the count of unsupported API endpoints to five for Claude Models on Google Cloud (Google managed), where requests to Claude go through the supported Messages API.